**What changes when Enterprise Frontier Safeguards is turned on for a workspace**

A company that Anthropic has approved to offer Enterprise Frontier Safeguards (EFS) to its customers on Claude Platform carries their traffic in a workspace with EFS on. Whether that workspace is new or already exists, switching EFS on changes how several parts of the platform behave.

The central change is that Anthropic Human Review turns off. Human Review is the process in which an Anthropic team reviews what safety monitoring finds. Losing it has a consequence that reaches beyond the workspace: Claude Code data sharing in the Development Partner Program ends for the entire organization.

Access Transparency, the feature that records when Anthropic personnel access covered data, moves in the opposite direction. It turns on for the workspace, and it stays on permanently. Administrators should not expect entries right away, because it might record nothing for as long as 2 hours after it starts.

Batch processing depends on the organization's retention arrangement. In an organization with Legacy Zero Data Retention (ZDR), the EFS workspace refuses new batches. In any other organization, Anthropic keeps the prompts and responses of batches outside the organization's own storage bucket.

Some features are refused outright. New Claude Managed Agents sessions are one example. Sessions that already exist in the workspace stop taking new messages.

These effects differ in scope. The batch, agent and Access Transparency effects are described for the workspace that has EFS on, while the end of Claude Code data sharing applies organization-wide.